A block of Claude's reasoning that shows no text at all can still be a valid part of a Claude API response. The deciding element is the signature: with one present, the block counts as valid even though its text is `""`. Developers may meet this whether `display` is `"summarized"`, `"omitted"`, `"updates"`, or `"titles"`, because every display value allows an empty string in the `thinking` field of a thinking block.